**Q: A couple of tools weren't available for my run, and we haven't been near a wet lab yet. I gather the binder-gauntlet dossier expects me to spell out both kinds of gap rather than skip them. True?**

True. Section 9 of Anthropic's binder-gauntlet dossier template, "Not checked, and why", lists both. The first list holds every item from Parts A and B of the skill that you did not run, with reasons such as an absent tool, a licence, time, or no available sequence. The second holds every lab-only property: expression/SEC (size-exclusion chromatography), affinity/kinetics, specificity panel, Tm (melting temperature), protease/serum stability, structure, immunogenicity assays and PK (pharmacokinetics).